To have Claude work on the web in Claude Cowork with nothing to install, a user can rely on the browser that appears in the Claude side panel of the Cowork desktop app. That browser belongs to Claude, and it depends on the desktop app staying open and online. If the app is closed or offline, the requirement isn't met. This option is the Cowork built-in browser, which Team and Enterprise organizations control with an organization setting.